Claude Sonnet 5.5 and Claude Haiku 5.5 divide the work in each conversation with Style Advisor, J.Crew's AI stylist launched on November 12, 2026. Claude Sonnet 5.5 acts as the stylist and decides each step of the response. Claude Haiku 5.5 handles quick, focused tasks so that Style Advisor answers quickly.